**`Wolfram Language code:` and the closing website link**

`Wolfram Language code:` labels a code snippet inside the Wolfram Alpha LLM API result shown in the Claude Cookbook recipe of April 3, 2024, which uses that API as a tool for Claude. In the population example the snippet appeared in one section only, flags:

```text
Wolfram Language code: Dataset[EntityValue[{Entity["Country", "India"], Entity["Country", "China"], Entity["Country", "UnitedStates"], Entity["Country", "Indonesia"], Entity["Country", "Pakistan"]}, EntityProperty["Country", "Flag"], "EntityAssociation"]]
```

The result's last item was a link to the Wolfram|Alpha website result for the same query.